**Got an `applicationToken` back from Bedrock for our EFS platform application. Which URL takes it?**

Put it in the fragment of Anthropic's Verification Portal link, replacing the placeholder after the equals sign:

```text
https://portal.anthropic.com/partner-login/aws#applicationToken=<application token>
```

Two rules apply to this link when you apply as an Enterprise Frontier Safeguards (EFS) platform on Amazon Bedrock. Open it within an hour, and treat it as a secret, the way you would a credential. Have your Anthropic sign-in ready, because the portal is where you sign in to the organization that will hold your user profiles. Once your AWS account is linked to an organization there, you can't unlink it yourself.